To avoid keeping a token file up to date in a GitHub Actions job that uses Workload Identity Federation for the Claude API, let the Anthropic SDK get GitHub's OIDC token straight from `ACTIONS_ID_TOKEN_REQUEST_URL`, an endpoint that stays valid for the whole job. Except in Java, this is done by giving the SDK a token provider that calls the endpoint, in place of the file path set in `ANTHROPIC_IDENTITY_TOKEN_FILE`.